Rows keep appearing in a birdwatching app's database after an operator ended the agent's import run, even though the call for the import function came back as an error.

This matches how self-hosted Claude Managed Agents (beta) treats synchronous custom tools, meaning those defined with `@beta_tool`. When a session is stopped, the worker handling it normally cancels in-flight tool calls. A Python SDK worker can't cancel a synchronous custom tool, though. It first waits for such calls to finish, up to 150 seconds in total rather than per call. After that it posts an error result for each unfinished call and leaves the tool running.

An error result therefore doesn't show that the function quit, and the import may still be writing. Passing `force=True` to the stop call wouldn't have helped, because forcing never ends an in-flight tool call sooner.